A runbook at a freight-boat charter company needs one copyable command: given the signed log statement saved last month, which covered 1,180 entries, fetch evidence that today's log builds on it. The writer also wants to describe what comes back.

The Compliance API provides this as a consistency proof for the Access Transparency transparency log (beta). The saved statement is a checkpoint, and 1180 is its tree size.

```bash
curl --fail-with-body -sS -G \
  "https://api.anthropic.com/v1/compliance/transparency_log/consistency" \
  --data-urlencode "from=1180" \
  -H "x-api-key: $ANTHROPIC_COMPLIANCE_ACCESS_KEY" \
  -H "anthropic-version: 2026-10-21"
```

Three fields make up the JSON reply:

- `type` is always `transparency_log_consistency_proof`.
- `hashes` is an array of base64 proof hashes, in RFC 9162 order.
- `checkpoint` is the latest signed checkpoint, the one the proof extends to, and it carries the tree size.

The new size is read from `checkpoint` itself.